**Pointing at files without sending their contents**

A data engineer named Tobias likes typing `@` and a file name in Claude Code to point at his large CSV exports. He only wants to say which file he means, and he would rather have Claude open it on its own than receive the whole file with his prompt. His workaround was to type out each path by hand and skip the `@`.

The environment variable `CLAUDE_CODE_DISABLE_FILE_MENTIONS`, added in Claude Code 2.1.299 (October 14, 2026), fits this need. When it is in effect, Claude gets the paths of `@` file mentions rather than the files' contents, and it reads those paths with its file tools. Tobias can keep mentioning files with `@`, and the contents reach Claude through its file tools instead of through the mention. Running `claude --version` shows whether his install is 2.1.299 or later.